**Q: We plan to use the Agent SDK or the hosted setup instead of the Messages API runtime. How is the static prompt handled there?**

In the anthropics/commerce-agents repository, the Agent SDK runtimes pass the same static text as the other runtimes, with `SKILL_TOOL_ADAPTER` added, and the same contracts. The SDK caches them.

For hosted deployments, the manifests carry the static text as a file named `system.md`. The script `scripts/check.py` compares that file with the builder. The static text in question is what `build_static_system(config, skills)` renders: identity, the most-turns rules, the fence notice and the skill index.